**Worked example: preparing a motion with Midpage Legal Research**

Suppose a litigator needs to draft a motion in a case pending in a state court and is working in Claude with Midpage Legal Research, a plugin from the Claude marketplace for US legal research. The work could proceed in five steps.

1. **Review the record.** The litigator asks Claude to go through the docket and filings in the case. The plugin reaches live dockets from federal and state courts, covering both PACER and state court dockets and filings.

2. **Identify the governing standard.** Next comes the question of which legal test controls the motion. Midpage Legal Research supports research in state and federal law alike, along with identifying governing standards.

3. **Find opinions.** The litigator describes the legal issue, and Claude searches court opinions on that basis. If an opposing filing cites a particular decision, Claude can search by that citation instead. Keywords offer a third route.

4. **Study the reasoning.** For the opinions that matter, Claude analyzes the case law, examines how the court reasoned and retrieves supporting quotations, with links back to where they appear.

5. **Draft.** With the research assembled, the litigator turns to writing. The plugin's marketplace listing says the research can be used to develop arguments and to draft motions grounded in primary law, and it names briefs and legal memoranda as well.